**Briefing for estimators: the approval gates in `rfq-to-quote`**

**What it is.** `rfq-to-quote` is one of twelve skills in Claude for Manufacturing, a plugin in the anthropics/claude-plugins-official GitHub repository whose skills also write nonconformances and 8Ds, diagnose breakdowns and report morning numbers. The plugin is a reference implementation provided AS IS, without warranty. It is not actively maintained or monitored and is not accepting contributions.

**What it prepares.** Starting from an RFQ (request for quote) and its drawings, the skill checks the job against what the plant can build, drafts questions for the customer and offers a provisional bid/no-bid. Later it gathers cost history, routings and closed-job actuals, builds an internal estimating model in Fusion where connected, and works out machine hours for each operation, labelling every hour's basis. The drafted quote shows its cost basis.

**What the estimator decides.** There are four approval gates:

1. Gate 1: send the questions.
2. Gate 2: confirm the bid/no-bid.
3. Gate 3: confirm the design.
4. The fourth gate: release the quote.

By the skill's design, nothing goes to a customer unless the estimator releases it.

**Expect a wait after the first five steps.** Steps 1 to 5 run when the RFQ lands, and the chain then pauses for the customer's answers, often for days. According to the skill, this is usually the longest single stretch in quote turnaround, and treating the chain as a one-sitting job is the main way it goes wrong.

**Expect Gate 3 on every line.** Cost history and routings are pulled at step 6, before the step 7 design step, since a current-revision routing makes the design a cross-check and not the basis of the price. Step 7 may be skipped, but Gate 3 never is. A repeat part also stops there, on its routing and tolerances.